The most recently rotated JWT-SVID identity token reaches Anthropic at each token exchange when spiffe-helper maintains it in a file, because the Anthropic SDK opens that file again every time. For a Python SPIFFE workload, the Claude API client needs an empty constructor only:

```python
import anthropic

client = anthropic.Anthropic()
```

The environment supplies the rest through `ANTHROPIC_FEDERATION_RULE_ID`, `ANTHROPIC_ORGANIZATION_ID`, `ANTHROPIC_SERVICE_ACCOUNT_ID` and `ANTHROPIC_WORKSPACE_ID`. The file's location, such as `/var/run/secrets/anthropic.com/token`, goes in `ANTHROPIC_IDENTITY_TOKEN_FILE`.